**Fields of a `billing_error` response on `/v1/messages`**

`billing_error` is one value of `error.type` in a linked billing refusal from `/v1/messages` (Claude Platform OAuth, beta). The body has a top-level `type` of `"error"`, and its `error` object holds `type`, `message` and `details.error_code`:

```json
{
  "type": "error",
  "error": {
    "type": "billing_error",
    "message": "...",
    "details": {
      "error_code": "linked_organization_spend_limit_reached"
    }
  }
}
```

Linked billing's `401` and `503` errors have no error code. Identify those by HTTP status and `error.type`.